DoorDash co-founder Andy Fang, responding to Boris Cherny's summary of "less process, less design docs, less reviews" on Office Hours, described streamlining or reimagining process, for example by having designers work directly in prototypes and in the code. He cautioned that some process exists for important reasons, such as compliance-related work. In those cases he suggested asking the team how agents could automate much of it or make it faster, if the goal is to shrink the timeline by 3x.